**The cache breakpoint and `cache_control`**

A cache breakpoint is the marker that turns on Claude prompt caching for part of a request. In Claude Academy's course on Claude with Google Cloud's Vertex AI, work done on messages is not cached automatically, so the developer adds the breakpoint by hand. It takes the form of a `cache_control` field with the type `ephemeral`, placed on a block. In Python:

```python
{
  "type": "text",
  "text": "Hi there!",
  "cache_control": {"type": "ephemeral"}
}
```

The text here only illustrates the shape. "Hi there!" is far too short to reach the minimum length for caching.